# Two turns that both hit max_tokens, and why only one is dangerous

Consider a TypeScript program that streams from `client.beta.messages.toolRunner` with the model `claude-opus-5-6`, `stream: true`, and a `betaZodTool` named `save_note` whose schema is `z.object({ text: z.string() })` and which has eager input streaming on. The `stop_reason` on each finished message reports why the turn ended, and `max_tokens` means the output limit was reached.

**Turn A is an explanation with no tool call.** The message has no `tool_use` block. Nothing special is needed: the loop ends, and the runner hands back the truncated text as its final message.

**Turn B is a call to `save_note`.** The SDK parses the tool input when the block closes, and the runner validates it against the Zod schema. That validation keeps `run()` away from input that fails, such as a missing or mistyped field. A shortened input can pass it, though, and `save_note` would then store an incomplete note. On `@anthropic-ai/sdk` releases before 0.121.0 the runner executes such a turn's tools regardless of the stop reason.

One check separates the two turns:

```typescript
class TruncatedToolInput extends Error {}

for await (const messageStream of runner) {
  for await (const event of messageStream) {
    // render events
  }
  const message = await messageStream.finalMessage();
  const hasToolUse = message.content.some((b) => b.type === "tool_use");
  if (message.stop_reason === "refusal") break;
  if (hasToolUse && message.stop_reason === "end_turn") break;
  if (hasToolUse && message.stop_reason !== "tool_use" && message.stop_reason !== "pause_turn") {
    throw new TruncatedToolInput(`tool input cut off by ${message.stop_reason}`);
  }
}
```

Turn A has `hasToolUse` false and passes through. Turn B throws before the runner reaches `run()`, and the surrounding `catch` should rethrow `TruncatedToolInput` instead of retrying. The same after-turn check is also the place to stop on `schema_enforcement_failed`. A different case is input JSON that cannot be parsed at all, which rejects the `for await` iteration itself.